A student writing her first in-chat interface for a study-planner tool wants to know the skeleton before she worries about looks: how does the page receive what the tool sends back, and in what order do things start? The widget templates in the `build-mcp-app` skill (`mcp-server-dev` plugin, anthropics/claude-plugins-official) share one client pattern inside a `<script type="module">`. They take `App` from `globalThis.ExtApps`, construct it with a name and version plus an empty object, assign `app.ontoolresult` to parse the tool's text content as JSON, and only then call `await app.connect()`. The picker's version, trimmed, looks like this:

```html
<script type="module">
/*__EXT_APPS_BUNDLE__*/
const { App } = globalThis.ExtApps;
(async () => {
  const app = new App({ name: "Picker", version: "1.0.0" }, {});

  app.ontoolresult = ({ content }) => {
    const { items } = JSON.parse(content[0].text);
  };

  await app.connect();
})();
</script>
```

The placeholder comment is replaced at server startup with the ext-apps bundle that defines `globalThis.ExtApps`.